**Worked example: upgrading a prompt from Claude Opus 4.8 to Claude Opus 5.6**

Suppose an agent's prompt was tuned on Claude Opus 4.8 and will now run on Claude Opus 5.6. Each Opus version has an Anthropic prompting guide, and the later guides describe changes from a predecessor, so the guides can be read as a chain.

The starting point is the Claude Opus 4.8 guide. It deals with response length, effort and thinking-depth calibration, tool use triggering, literal instruction following, subagent control, and design and frontend defaults. Apart from subagent control, these match the areas where Claude Sonnet 5 differs from Claude Sonnet 4.6.

Next comes Claude Opus 5, which departs from prior Opus models in response length and verbosity, user-facing progress updates, written deliverable length, task scope and over-verification, subagent control and self-correction.

Claude Opus 5.5 follows, compared with Claude Opus 5. Its differences are effort calibration, prompts written for thinking disabled, user-facing progress updates, safeguard refusals and tools for complex visual inputs.

The chain ends at Claude Opus 5.6, compared with Claude Opus 5.5. The changes concern effort, research and long agent tasks, progress updates, the detail and length of written work, and safeguard refusals.

If the agent writes long reports, two entries stand out: written deliverable length in the Opus 5 guide, and the detail and length of written work in the Opus 5.6 guide. If it reports status while working, progress updates appear in all three Opus 5-series guides. For changes beyond a single model, Anthropic's "Prompting best practices" also has migration considerations for prompts written for earlier generations.